**Where are the instructions for `cma-server files audit`?**

*Someone told me to "run the files audit" after our self-hosted Claude Managed Agents restore. What is that, and do I look in the old release's docs since that's what we rolled back to?*

`cma-server files audit` lists the Files API files whose contents are gone after a database restore. For how to run it, follow the documentation in the new release's archive rather than the old one. If you restored without changing releases, old and new both mean the release you run.

This step matters only when the restored deployment uses the Files API. If yours doesn't, skip it.